The entry point of a flow in a Claude app is the function, endpoint or script that takes a user input and produces the output that matters. Once the flow to evaluate is chosen, finding this entry point establishes what "the app" means for the eval. Read enough of it to learn five things: the model, the provider being called, the system prompt, the tools, and the form of the output, which may be text, JSON, a tool trajectory or a file.